Can the Claude API be plugged into .NET code that is built around Microsoft's AI abstractions? With the Anthropic C# SDK it can, and two of the SDK's types qualify: `AnthropicClient` and `Anthropic.Services.IBetaService`. Both can be used with other libraries that integrate with the core abstractions in `Microsoft.Extensions.AI.Abstractions`. This works because the SDK ships its own implementation of an interface defined in that library, `IChatClient`.